The highest version number differs from one Claude family to the next, so a configuration that maps each family to its top current model needs three different numbers. Version 5.6 tops Opus and Sonnet, giving `claude-opus-5-6` and `claude-sonnet-5-6`. Haiku peaks at 5.5 with `claude-haiku-5-5`. Fable and Mythos both stop at 5.2, as `claude-fable-5-2` and `claude-mythos-5-2`, and the Mythos entry works only for verified organizations.